**Comparing the tool groups of the Kolena connector for Claude**

Kolena is a Claude marketplace connector that turns repeated document review into a Kolena Agent. It offers 20 tools, all named with the `kolena_` prefix, spanning agents, folders, prompts, uploads, runs, accounts, workspaces, billing and usage. Four of its groups are compared here by the verbs that appear in their tool names.

| Group | Tools | Verbs |
|---|---|---|
| Agents | `kolena_create_agent`, `kolena_get_agent`, `kolena_list_agents`, `kolena_update_agent` | create, get, list, update |
| Folders | `kolena_create_folder`, `kolena_list_folders`, `kolena_update_folder` | create, list, update |
| Prompts | `kolena_create_prompt`, `kolena_update_prompt`, `kolena_delete_prompt`, `kolena_run_prompts` | create, update, delete, run |
| Account and usage | `kolena_list_accounts`, `kolena_list_workspaces`, `kolena_get_billing_summary`, `kolena_list_usage_records` | list, get |

Agents and folders share the create, list and update verbs, but of the two only Agents have a get tool. Prompts differ from both: they have no list or get tool, yet they have a run tool and a delete tool. That delete tool, `kolena_delete_prompt`, is the only one in the connector, so there is no matching delete tool for Agents or folders. The account and usage group is named entirely with list and get verbs, covering accounts, workspaces, the billing summary and usage records.

These four groups hold 15 tools. The other five of the 20 concern uploads and runs.